A head of product hears that legal now has an AI-assisted risk deep-dive. He asks whether every feature on the roadmap will have to go through it, and whether it will tell his team yes or no.

The answer to both is no. The feature-risk-assessment skill in Anthropic's product-legal plugin (claude-for-legal repository) does not assess every feature; most features get a launch review, the plugin's broader check, and nothing more. The deeper assessment is meant for issues such as a novel pattern or an area with active regulatory attention. The skill also does not make the decision. It frames the decision, and someone with authority picks an option. His team should expect a launch review in most cases, and for escalated features a document that a responsible person reads before choosing.